Claude Science, Anthropic's beta product for scientific analysis, handles the compute side of a project. It builds and manages the environments that each analysis needs, writes batch scripts, and then submits and manages jobs on the user's own machine or on a remote compute cluster. Variables, dataframes and loaded models stay in memory across the whole analysis, which keeps iteration fast.